**The `vault_url` field for `azure_key_vault`**

`vault_url` holds the address of the Azure Key Vault that a self-hosted Claude Managed Agents server uses for vault credential secrets. It appears in the `secret_store` block of the settings file, next to `type: azure_key_vault` and a `prefix` reserved for the server.

```yaml
secret_store:
  type: azure_key_vault
  vault_url: https://my-vault.vault.azure.net
  prefix: cma-server-prod--
```

Changing `vault_url` afterward means the server stops finding the secrets that it wrote before, until the old value is restored.